Slow use of Model Context Protocol (MCP) tools in a Claude Code plugin can be examined from four angles. One is whether many individual calls could be replaced by batched queries. Another is whether results are being cached in the cases where caching is appropriate. A third is whether some tool calls are unnecessary and can be dropped. The last is whether calls are made in parallel wherever that is possible. The plugin-dev toolkit groups these checks under "Performance Issues" in tool-usage.md, its mcp-integration reference in the anthropics/claude-plugins-official repository.